**Q: Admins get three extra tools in our Claude app and other roles get their own subsets, via `tools=build_tools(user)`. The system prompt is shared. Does that part at least cache across users?**

Not between users whose tool sets differ. A Claude prompt renders `tools` first, then `system`, then `messages`, which puts tools at position 0. Prompt caching is a prefix match, so a difference at the very start invalidates everything behind it, including your shared system prompt. A tool set that varies per user leaves nothing cacheable across users.

Send one fixed tool list, serialized deterministically by sorting on name, and pass the user's mode as message content instead of swapping tools.